At a logistics company, all outbound traffic has to pass through a proxy server. Dana, the network administrator, set a single catch-all proxy variable on every workstation years ago. After a Claude Code update, she notices that the requests that fetch the organization's settings are no longer going through that proxy.

Claude Code 2.1.323 (November 12, 2026) changed organization settings and policy requests so that they no longer use a proxy set only by `ALL_PROXY`. A network that needs a proxy for those requests has to set `HTTPS_PROXY`.

Dana adds the variable to the workstations' environment, using her company's own proxy address:

```bash
export HTTPS_PROXY=http://proxy.example.com:8080
```

The change concerns setups where `ALL_PROXY` was the only place the proxy was named, and it was reported for organization settings and policy requests specifically.